`demo_common/` is the host code shared by the four demo APIs in the `examples/` directory of Anthropic's anthropics/commerce-agents repository. The retail example, the ACME store demo, takes its sessions and identity from this directory. In that scheme a session id stands for either a demo profile or the one merchant.